Two domain names can appear the same on screen and still be separate domains, as happens when a Cyrillic letter replaces a Latin one in `amazon.com`. Such lookalike Unicode names can get past the allow and block lists on the Claude API's web server tools. The precautions are writing every list entry in ASCII only and checking existing entries for any non-ASCII character. This kind of bypass is called a homograph attack.